Opus support for structured outputs on Claude Platform covers seven model IDs:

- `claude-opus-5-6`
- `claude-opus-5-5`
- `claude-opus-5`
- `claude-opus-4-8`
- `claude-opus-4-7`
- `claude-opus-4-6`
- `claude-opus-4-5-20251101`

With any of these, a request can include a JSON schema and Claude's response follows it, which suits tasks such as turning invoice text into fields. The feature is stable, and `claude-opus-4-5-20251101` is the only ID in this list that ends in a date.